Preserved thinking on the Claude API ties the validity of a `thinking` block to everything that comes before it in a request. The block stays valid only while three things remain unchanged: the `system` prompt, the `tools`, and the earlier messages. Together these make up the history, or prefix, in front of the block. If application code edits any part of that prefix between turns, the `thinking` block is invalidated.